Hundreds of finished Jobs clutter Gustavo's Kubernetes cluster, one for each coding session his hospital software team has run. A sister team on virtual machines has the same pile-up of leftover VMs.

Both teams use on-demand runners in Claude Code self-hosted environments, a public beta on Team and Enterprise plans. There the `spawn-runner` hook submits one workload, such as a Kubernetes Job or an EC2 instance, for each runner. Flags like `--release-idle-session-min` make the runner exit, and the workload behind it should then be removed. Gustavo can set `ttlSecondsAfterFinished` on the Kubernetes Job that his hook submits. The other team can have the VM's start script delete the VM after the runner exits. A leftover workload also blocks re-opened sessions when a hook names workloads by session ID, so both hooks should use `CLAUDE_RUNNER_ORDER_ID` for names.